**From new outline to cards, from weak cards to MBE practice**

Fresh outline material is a prompt to make cards, and weak card results steer bar practice. When a student finishes building or extending an outline with outline-builder, Claude should offer flashcards drawn from what was added. When a bar prep subject shows poor flashcard stats, bar-prep-questions weights that subject higher in MBE drilling. Both links, along with a separate one to socratic-drill, are integrations of `/law-student:flashcards` in Anthropic's claude-for-legal law-student plugin.